Skiers rely on a snow-report app whose agent pulls conditions from a resort's website. The developer listed `example.com` as reachable, yet requests to `www.example.com` and `lifts.example.com` come back as a 403 naming the blocked host.

In Claude Managed Agents (beta), a cloud environment with `limited` networking matches `allowed_hosts` entries strictly. The bare entry `example.com` admits that exact host and no subdomain, so `www.example.com` stays closed. The wildcard `*.example.com` admits every subdomain but leaves out `example.com` itself. The two forms never overlap, so replacing one with the other would only move the gap. An agent that needs both the main domain and its subdomains needs both entries, as in this Python SDK call:

```python
environment = client.beta.environments.create(
    name="snow-reports",
    config={
        "type": "cloud",
        "networking": {
            "type": "limited",
            "allowed_hosts": ["example.com", "*.example.com"],
        },
    },
)
```